CourtListener, the Claude plugin built by Free Law Project, supports four kinds of task according to its marketplace listing. Users can search case law across U.S. federal and state courts, and they can retrieve full case metadata. They can also extract legal citations and verify them against a canonical database. The fourth task is setting up alerts, either for new opinions or for docket updates.